Questions such as what exists in a plant model, which things are connected, and what an upstream or downstream impact trace shows can be put to a Timebase Atlas domain that has been compiled. The answers come from Cypher queries that are written and then run with `ExecuteCypherQuery`. In the Claude marketplace's Timebase Atlas plugin, query-atlas is the component that does this.